**We're a Microsoft Teams shop, not a Slack one. Does that leave us out of the chat features in the Engineering plugin from Anthropic's knowledge-work-plugins repo?**

It doesn't. Slack is the MCP server (connector) that the Engineering plugin includes for its Chat category, but the plugin's CONNECTORS.md names Microsoft Teams as another option for that same category. The plugin's files refer to chat through the placeholder `~~chat`, which means whichever chat tool you have connected. The practical difference is that Slack is listed as an included server and Teams is not, so Teams is one you would connect yourself. Chat is one of the inputs to the plugin's `/standup` command, which builds an update from recent commits, PRs, tickets and chat.